**Three Claude apps gateway settings for identity provider edge cases**

These settings adapt a Claude apps gateway, which Claude Code users sign in to, to particular OpenID Connect (OIDC) identity provider setups:

* `CLAUDE_GATEWAY_ALLOW_LOOPBACK=1` is required when the OIDC issuer is a loopback address.
* `oidc.use_pkce: false` is for an identity provider that rejects Proof Key for Code Exchange (PKCE).
* `oidc.ca_cert_pem` is set when you use private PKI (public key infrastructure).